**"Policy Amendment Process"**

"Policy Amendment Process" is the name of an optional section that a user can ask Claude to add to a nonprofit's AI usage policy. It formalizes how the policy gets updated between annual reviews, for example after the adoption of new AI tools, after policy violations, when regulations change, or based on sector guidance. Claude Academy's "Generate an AI policy" use case suggests the request for organizations that want these interim updates written into the policy formally.